To have a workspace's Transcripts and Safety Cases delivered to the Amazon S3 bucket that holds its Sealed Safety Data under Enterprise Frontier Safeguards (beta), the Claude Console offers **Safety Case and Transcript storage**. With the Admin API, you reuse the ID given to `safeguards_storage` and the type `external`:

```json
"transcripts_storage": {
  "type": "external",
  "external_storage_id": "estrg_01SDCCSbTxrXDpWc1phhtcfK"
}
```

The two storage settings can travel together, in which case Anthropic halts the entire request if either fails a check. The full name of the field is `inference_data_privacy.transcripts_storage`.